Turn one was refused and a fallback model answered; turn two should go straight to that fallback model. Under client-side fallback, the beta Claude SDK retry middleware, this requires remembering the takeover. The app makes a single state object for the conversation and passes it with all of that conversation's requests. Python code does so with a `with` block on a middleware-equipped `client`:

```python
with state:
    response = client.beta.messages.create(
        model="claude-opus-5-5",
        max_tokens=1024,
        messages=[{"role": "user", "content": "And in C++?"}],
    )
```

The object is created as `state = BetaFallbackState()`, imported from `anthropic`.